An HR manager at a logistics firm is rewriting the first-week schedule for new hires and wants to know what an AI company teaches its own people at the start.

Anthropic described its onboarding in an August 20, 2026 post about Claude Academy, its learning resource whose instruction mirrors how the company educates its employees. Anthropic believes the journey to AI fluency begins on an employee's first day. During onboarding it teaches all employees three things: the 4D AI Fluency Framework, best practices on managing what agents know, and how fast the AI exponential moves. Employees also practice making intentional decisions about which tasks AI should do and which they should do themselves. They learn the mistakes AI tends to make, so that they can review AI-generated work more effectively. Because Claude Academy mirrors this approach, the manager can look there for related instruction.